The memory-management skill in Anthropic's productivity plugin (repository anthropics/knowledge-work-plugins) sets formatting conventions for Claude's memory files. Terms in CLAUDE.md, the working-memory file, are bolded for scannability. The glossary uses tables for easy lookup. Filenames are lowercase with hyphens, as in the samples `todd-martinez.md` and `project-phoenix.md`. Nicknames and alternate names are always captured.